**Q: How do I turn off the interactive view on `ant` list commands?**

Add `--format auto`. The `ant` CLI opens an interactive explorer by default whenever you run a list command in a terminal, and `--format auto` overrides that default. For instance, to print the text of the agent's messages in a Claude Managed Agents session without landing in the explorer, run:

```bash
ant beta:sessions:events list \
  --session-id session_01JZCh78XvmxJjiXVy3oSi7K \
  --type agent.message \
  --transform 'content.0.text' \
  --raw-output \
  --format auto
```

In that command, `--type` selects the event type, `--transform` picks the text of each message's first block, and `--raw-output` removes the quotes. Overriding the explorer is the job of `--format auto`.